Mid-conversation system messages and `<system-reminder>` blocks are the preferred and fallback ways to inject instructions into a running Claude API agent without editing its cached system prompt. The preferred form is appended to `messages[]` on models that support it:

```
{"role": "system", ...}
```

A supporting model treats that message as an operator-authority instruction rather than user text. On models without support, a `<system-reminder>` text block goes in the user turn instead.